Anthropic's clinical-trial-forecast skill has a report style guide that keeps paragraphs short: one point, made in 2–4 sentences. A paragraph that goes past five sentences or holds more than three numbers is split, or its numbers are moved into a table. Each section and each paragraph begins with a plain-language sentence stating what it establishes and why that matters, ahead of any number. The aim is that a reader never meets a figure without knowing which trial it comes from and why it is raised.